Sofia's coding assistant sends long conversations whose opening part should be the same from one turn to the next. On some turns that opening isn't fully reused from the cache, and she can't see why.

The Claude API's beta Messages API has request-level diagnostics for this question, described by two types. `BetaDiagnosticsParam` currently carries the previous response id, for prompt-cache divergence reporting. That id is `diagnostics.previous_message_id`, and it names the earlier request to compare against. `BetaDiagnostics` holds the explanation: why the prompt cache could not fully reuse the prefix of the request named by `diagnostics.previous_message_id`.

Sofia's code keeps the id of each response and supplies it as `diagnostics.previous_message_id` on the following request. She then reads the `BetaDiagnostics` object for the reason that the prefix, the leading part of the earlier request, was not fully reused.